Three colleagues at a freight-tracking startup each pulled a list of claude.ai project IDs, and the counts disagree. The developer merging them suspects a bug, but the three sources cover different sets of projects.

- **Export CSV** on the spend by project or tag page lists projects with spend in a chosen period, up to the last 30 days.
- The Claude Enterprise Analytics API lists projects with activity in the requested period. For classic projects, that means chat activity.
- List projects in the Compliance API lists every project, including deleted classic projects and unused ones.

The choice depends on which projects need project tags (beta, header `ce-project-tags-2026-10-09`). The Compliance API's `read:compliance_user_data` scope can read every chat, file, and project, so it belongs on a separate key from the one that sets tags.